**Q: We never set effort in our Java code. Does going from Claude Opus 5 to Claude Opus 5.6 change anything for us?**

**A:** Yes, the default drops a level. Claude Opus 5 defaults to `high` effort, while Claude Opus 5.6, Claude Sonnet 5.6 and Claude Opus 5.5 default to `medium`. On those three models effort is the control for thinking depth, because thinking is always on and a thinking budget returns a 400.

If you want to stay at the level you had, state it explicitly in the Claude API Java SDK through `OutputConfig`:

```java
MessageCreateParams params = MessageCreateParams.builder()
    .model("claude-opus-5-6")
    .maxTokens(16000L)
    .outputConfig(OutputConfig.builder()
        .effort(OutputConfig.Effort.HIGH)
        .build())
    .addUserMessage("Review this sorting routine.")
    .build();
```

The class to import is `com.anthropic.models.messages.OutputConfig`.